**How to run a local Claude Code review that follows your team's REVIEW.md**

REVIEW.md is a file in which a team writes its code review instructions. Local code reviews in Claude Code now follow it, a change that Anthropic announced in the claude.com changelog on Nov 30, 2026. These steps cover the conditions and the command.

1. **Confirm your version.** You need Claude Code 2.1.333 or later.

2. **Confirm your plan.** Any plan that includes Claude Code supports the review command.

3. **Check where the file is.** The review follows the REVIEW.md at the root of your repository, on the default branch, so that is the copy in which your team's instructions belong.

4. **Read what your team wrote.** Three kinds of instruction in the file shape the review: the severity guidance, the skipped paths, and the extra checks.

5. **Start the review.** In Claude Code, run:

```
/code-review
```

Suppose your team has listed some skipped paths and added a check of its own in the root REVIEW.md on the default branch. When you run `/code-review` on version 2.1.333 or later, the local review follows both instructions, along with any severity guidance in the same file. According to Anthropic, following the file in this way means that reviews check for what your team cares about.